The budget object of a Claude Managed Agents session has two keys, `type` and `max_list_cost`. `type` is always `"limit"`. `max_list_cost` contains an `amount` in cents, so `"2500"` means $25.00, and a `currency` given as an uppercase ISO-4217 code, of which `USD` is the only one supported. In the Python SDK the object is passed as `budget=` when the session is created, where it sets a hard spend ceiling.

```python
session = client.beta.sessions.create(
    agent=AGENT_ID,
    environment_id=ENVIRONMENT_ID,
    budget={
        "type": "limit",
        "max_list_cost": {"amount": "2500", "currency": "USD"},
    },
)
```